`next(block.text for block in response.content if block.type == "text")` is the expression that the Claude Cookbook recipe "Generate synthetic test data for your prompt template" (published August 16, 2024) uses to read Claude's reply in Python. It walks through the content blocks of a Claude API response and returns the text of the first block whose type is `"text"`. The recipe avoids `response.content[0]` because a response can start with a thinking block, and then the first element is not the text reply.

```python
message = next(block.text for block in response.content if block.type == "text")
return message
```